Software teams that work globally have to deliver the same content in many languages, a job known as localization. One platform built for that job, founded in Europe, brings together automation, AI orchestration and collaboration, and it powers its AI translation engine with Claude by way of the Claude Platform. That platform is Lokalise, the subject of a customer case study on claude.com.